**Q: Next quarter we plan to split our teams into several new Anthropic organizations. Our existing one has ZDR, so they'll all inherit it, right?**

They won't. Zero data retention (ZDR) is enabled per organization, and it does not automatically apply to new organizations created under the same account. The fact that your current organization has ZDR says nothing about the ones you create later.

For each new organization, your Anthropic account team has to enable ZDR separately. If you create three organizations, each of the three needs its own enablement. To confirm whether a given organization has a Legacy ZDR arrangement for the Claude API, check your contract terms or ask your Anthropic account representative.